Running on tainted nodes and staying on them are handled by different values in the Helm chart of the Claude Enterprise MCP tunnel stack. An operator whose Kubernetes cluster has such nodes covers the taints with `tolerations`. To keep the pods on those same nodes, the operator also sets `nodeSelector`. On an install that is already running, the edit has to be applied afterward.